**`O(servers)` list fetching under SEP-2567**

`O(servers)` is the list-fetching cost that SEP-2567, the Model Context Protocol (MCP) proposal created 2026-03-11, gives for an orchestrator with subagents once sessions are removed. The orchestrator fetches each list, such as `tools/list`, a single time, and every subagent reuses the cached result. A subagent inherits its parent's cached lists at zero cost. With sessions, the same workload required `O(subagents × servers)` calls.